A hiking-trail app has Claude compute elevation profiles by running scripts, and its developer is curious about trying a Fable or Mythos model. Would the sandbox come along? It would for seven models, which support the code execution tool, Claude's sandboxed container for Bash, Python and file work. In the Fable family they are `claude-fable-5-2`, `claude-fable-5-1` and `claude-fable-5`. In the Mythos family they are `claude-mythos-5-2`, `claude-mythos-5-1`, `claude-mythos-5` and `claude-mythos-preview`. Each accepts `code_execution_20250825`, `code_execution_20260120` and `code_execution_20260521`, so the app's current tool type remains acceptable. Platform matters for the last model: with Claude Mythos Preview, code execution is supported on the Claude API and Microsoft Foundry. The developer should confirm that the app calls Claude through one of those two before testing `claude-mythos-preview`.